An example document and an uncertainty instruction are two practices that improve an NDA triage draft from Claude Cowork. For the first, drop an example you like into the working folder, the folder that holds your NDA playbook and standard template, and Claude matches its structure and voice. For the second, add this line to the triage prompt:

```
flag anything you're not confident about
```

Claude's flags then tell you where to look first when you review the draft.